A data analyst new to the Anthropic Python SDK tries to print Claude's reply by reading `.text` on the first item of the response. With reasoning and tools turned on, that first item is not always the text she expects.

A Claude Messages API response holds a list of content blocks in `response.content`, and `block.type` tells them apart. Each type has its own attributes. A `thinking` block, Claude's reasoning, exposes `block.thinking` and `block.signature`. A `text` block exposes `block.text`. A `tool_use` block, a request to run a tool, exposes `block.name`, `block.input` and `block.id`.

```python
for block in response.content:
    if block.type == "thinking":
        print(block.thinking, bool(getattr(block, "signature", None)))
    elif block.type == "text":
        print(block.text)
    elif block.type == "tool_use":
        print(block.name, block.input, block.id)
```

On Claude Sonnet 5.5 (`claude-sonnet-5-5`), the thinking text is empty unless the request sets `thinking={"type": "adaptive", "display": "summarized"}`, because `display` defaults to `"omitted"` on that model.